# Reading a pass-rate drop against run-to-run noise

When a cost change on the Claude API lowers an evaluation's pass rate, the drop has two possible explanations: the change hurt quality, or the evaluation varied as it would have anyway. Telling them apart requires knowing how far identical runs differ.

Anthropic's measurements on the tau2-bench retail benchmark, all made on earlier models, show the method. Repeated runs of a single starting configuration differed by several tasks with nothing changed. For that reason, a search run with the Claude API skill's `/claude-api hillclimb` command should begin with a repeated baseline. The repeats supply the noise bar for the adoption gate, the check that decides whether the search keeps a change.

The same yardstick was applied to the skill's other cost command, which is meant to run before any search for savings. In Claude Code it is invoked as:

```text
/claude-api cost-optimize
```

It profiles where a workload's tokens go and then applies the cost levers in order, starting with prompt caching. Anthropic measured that first lever. The cache breakpoints the command produced reduced cost per task, and the pass rate did fall, but by less than the spread of identical runs. A team that had run the baseline only once would have seen the lower number with no spread to compare it to.

The first of Anthropic's two searches sorted its changes into two groups. Lowering effort and moving down a model tier produced the savings. Edits to the prompt brought no durable gain.